**Troubleshooting: a Create Skill Version request to the Claude API does not succeed**

*Situation:* a call to `POST /v1/skills/{skill_id}/versions`, which uploads a new version of an existing skill, comes back with an error.

**Read the error code first.** Look at `error.details.error_code` in the response body. This endpoint has six specific codes:

| Code | HTTP status |
|---|---|
| `claude_code_key_creator_not_member` | 400 |
| `cmek_key_disabled` | 400 |
| `cmek_key_network_blocked` | 400 |
| `organization_on_hold` | 400 |
| `storage_quota_exceeded` | 400 |
| `cmek_context_unavailable` | 503 |

Five of them share status 400, so the status alone does not tell them apart. The general HTTP errors that any Claude API method can return are possible here too.

**Check the shape of the upload.** The endpoint expects a `multipart/form-data` body whose `files[]` parameter is an array of files. An upload that spreads files over two top-level directories breaks the rule that all files share one. An upload whose SKILL.md is missing, or sits only in a subfolder, breaks the rule that SKILL.md is at the root of that directory.

**Check whether the name changed.** A Skill's `name` is a kebab-case slug that was fixed when the Skill was created. It came from the `name` in the first upload's SKILL.md frontmatter, or from the enclosing directory. The slug is immutable, and each later upload must resolve to that same value. If someone edited the frontmatter `name` or renamed the directory that supplies it, compare the result with the `name` field of an earlier `SkillVersion` object and restore the original value.